# Questions from a lab using Claude Science on a Team or Enterprise plan

**Our Claude Science results open as text. Is there an organization setting to check?**
Yes. Claude Science normally opens results in interactive viewers, which let you explore them beside a chat in Claude on a computer. On a Team or Enterprise plan, ask an Owner to go to **Organization settings > Artifacts** (https://claude.ai/admin-settings/artifacts) and check that **Artifacts** is on.

**One large genome file shows up as text. What should we do?**
Look at its size. If the file is over 10 MB, ask Claude for a smaller one. A single region of the genome is a typical request.

**Can we ask for visualizations other than animations?**
You can. Claude Science accepts requests for an interactive chart, network, 3D view, or map, in addition to animations of data that changes over time. Note that animations aren't available in the new version of projects (beta) and need a chat started outside the project.

**If I share a network or map, does the data go with it?**
It does. Animation and interactive visualization files include the data they show. Check them before sharing by either route: sharing the chat or sharing a single result.